**First week on Amazon Bedrock here. My tool kicks off a long data job, and I want Claude to keep chatting meanwhile. What models can I choose from?**

The feature you want is async tools: your application tells Claude the call is still running, then sends the result when the job ends. Amazon Bedrock supports it on the Messages API for 10 models:

- Claude Fable 5.1 and Claude Fable 5
- Claude Mythos 5.1 and Claude Mythos 5
- Claude Opus 5.5, Claude Opus 5 and Claude Opus 4.8
- Claude Sonnet 5.5 and Claude Sonnet 5
- Claude Haiku 5.5

Confirm which offering you're on before choosing. This list is for Amazon Bedrock. Amazon Bedrock (bedrock-runtime) and Claude Platform on AWS each have their own.